The finance partner at a subscription business asks the growth lead how many new customers to expect next quarter, and the growth lead has no statistician on the team.

Five simple forecasting approaches appear in the performance-report skill of Anthropic's marketing plugin:

- **Linear projection** extends the current trend line forward and is useful for stable metrics.
- **Moving average** smooths out noise by averaging the last 3-6 periods.
- **Year-over-year comparison** uses last year's pattern as a baseline, adjusted for growth rate.
- **Funnel math** forecasts outputs from inputs: X leads at a conversion rate of Y yield Z customers.
- **Scenario modeling** creates best case, expected case and worst case projections.

Because the question is about customers and the growth lead knows the lead volume and conversion rate, funnel math matches it. Scenario modeling would give finance three cases to consider.